**Keeping the first calls out of MCP Inspector load-test figures**

To send traffic to an MCP server before measurement begins, an MCP Inspector load test can open with an unmeasured phase on the connections the run will use. Its calls count toward no figure and do not use up `--load-requests` or `--load-duration`; they are described separately under `warmup` in the summary. An early stop in this phase ends the whole run, leaving no measurements. Stepped and ramped runs (`--load-steps`, `--load-ramp`) reject the option because their first stage fills that role. The option is `--load-warmup <sec>`.

```bash
mcp-inspector --cli <server> --method tools/call --tool-name search \
  --tool-arg query=mcp --load --load-warmup 5 --load-requests 500
```